A urologist has found the name of the Medicare policy that seems to apply to a procedure she is planning. The name is not enough. She needs to read the indications, the limitations and the date the policy took effect, and to see what her chart notes must show.

Alongside its search tools, the CMS Coverage connector for Claude has detail retrieval tools such as `get_ncd`, `get_nca` and `get_cal`. They fetch complete policy documents, including coverage criteria, indications, limitations, effective dates and documentation requirements. She can start with a question like "Is sacral nerve stimulation covered by Medicare for urinary incontinence?" and then ask Claude to pull up the complete policy document. The connector's scope is Medicare Part B; it excludes Part D prescription drug formularies and Part A inpatient hospital coverage.